# Configuration review: a managed profile for standard Claude Desktop

An administrator submitted a managed profile (settings deployed by device management) for laptops that use standard Claude Desktop. The goal is to stop people from setting up their own inference provider in the app or using the Claude API account sign-in. The proposed key and value:

```
deploymentMode: 1p
```

The submitter's note reads: "Account limits are handled by **Block other accounts after a member signs in** in the console."

**Approved: the choice of key.** The console switch blocks neither in-app inference providers nor the Claude API account sign-in. Setting `deploymentMode` to `1p` in a managed profile is the way to stop both. Devices on versions before 4.16336.0 also need `disableDeploymentModeChooser`.

**Change required: account limits.** Where a profile restricts the deployment mode, the switch and the **Allowed organizations** list do not apply. Add `forceLoginOrgUUID`:

```
deploymentMode: 1p
forceLoginOrgUUID: ["ID-1","ID-2"]
```

Several organizations go in as a JSON array entered as one string, and a single ID goes in without braces or quotation marks. On any device that has this key, its value applies instead of the switch and the list.

**Warning: check the target group.** With `deploymentMode` at `1p`, Claude Desktop ignores the Enterprise Admin Console, so keep this profile off devices meant to run the console's settings.

**Related finding.** The team's second profile sets an inference provider, and the submitter expects **Require this organization in Claude Desktop** to prompt those users to switch. It will not while the app is open on that profile's configuration. A profile that sets bootstrap keys suppresses the prompt in the same way.